Rule R6 of the science reference in Anthropic's `k12-lesson-differentiation` skill instructs Claude not to announce scaffold removals to students. If a structured observation sheet is used in Task 1 but not in Task 3, its absence is silent. The worksheet carries no label, aside or comment such as "(No template this time)" or "Try it without the frame." The scaffold simply does not appear, and students encounter the task on its own terms.